**`attributionProject` in Claude Code managed settings**

`attributionProject`, when set in managed settings, stops developers from choosing a different claude.ai Project for usage reports through their own settings files or `--settings`.

```json
{
  "attributionProject": "4b1d7e2a-9c3f-4e8a-b6d1-2f5a7c9e0b13"
}
```

One route stays open: a developer can set the `CLAUDE_CODE_ATTRIBUTION_PROJECT` environment variable before starting Claude Code and pick another Project that way. The key requires Claude Code v2.1.305 or later.